Kwame, an infrastructure lead at a publishing house, has been asked to register a key setup from the company's own key management service with its Claude organization. Afterwards he wants to see everything of that kind the organization has on record.

In the Claude API's beta reference, this record is called an external key config, and it can be validated against the customer's KMS (key management service). The Create External Key endpoint creates a config owned by the caller's organization:

```
POST /v1/organizations/external_keys
```

The List External Keys endpoint uses the same path with a different method and lists the external key configs in the caller's organization:

```
GET /v1/organizations/external_keys
```

Kwame sends the `POST` to create the config, then the `GET` to see it among his organization's configs.